**I'm writing Ruby and dreading building JSON schema hashes for every Claude tool. Is that still required if I use the SDK's tool runner?**

No, the Anthropic Ruby SDK produces the JSON schema for you. For the tool runner (beta), which executes tools when Claude calls them, you subclass `Anthropic::BaseTool` and fill in three parts. `doc` sets the tool's description, `input_schema` points to the class listing its parameters, and `call(input)` holds the code that runs.

```ruby
class CalculateSumInput < Anthropic::BaseModel
  required :a, Integer, doc: "First number"
  required :b, Integer, doc: "Second number"
end

class CalculateSum < Anthropic::BaseTool
  doc "Add two numbers together"
  input_schema CalculateSumInput

  def call(input)
    (input.a + input.b).to_s
  end
end
```

Conversion from this Ruby definition to the JSON schema format happens automatically inside the SDK.